**Previews work when my main agent replies but vanish whenever a subagent does the work. Bug in Managed Agents?**

That's expected behavior. A Claude Managed Agents stream connection previews only the thread it is reading, and activity on any other thread is never previewed there. The session-level stream's previews are scoped to the primary thread.

Seeing buffered events with no `event_start` or `event_delta` has two possible causes: the turn ran on a different thread, or this connection didn't opt in with `event_deltas[]`. Since your previews appear for the main agent, suspect the first. List the threads to find which one ran:

```
GET /v1/sessions/{sid}/threads
```

Then open that thread's own stream, `GET /v1/sessions/{sid}/threads/{tid}/stream`, with `event_deltas[]` set on that connection too.